**When the file itself yields no Purview label (Inference hooks file checks, beta)**

Images and text files are examples of kinds of file from which Anthropic doesn't read Microsoft Purview labels. When such an upload reaches a Claude Enterprise organization's AI security server in an Inference hooks file frame, `sensitivity_labels.type` is `not_applicable`. A different case is a file that is able to hold a label but has something about it that blocked the read. That upload is reported as `unreadable`, with a `reason` naming the obstacle: `damaged`, `encrypted`, `too_large`, or `legacy_binary`. If none of those four describes it, `reason` is `null`.

```json
"sensitivity_labels": { "type": "not_applicable" }
```